An art director's new banner has mild wording, but it shows a rival's logo crossed out in red. He asks whether passing the banner through the legal team's copy review clears the artwork too.

It does not. The marketing-claims-review skill, part of the product-legal plugin in Anthropic's claude-for-legal repository, reviews words only. Design and imagery are outside what it reviews.

The skill does account for pictures that say something on their own. If an image implies a claim, it tells Claude to flag it, and its example is this very case: a competitor logo with a red X through it. An implied claim is one that is not stated outright but that a reasonable reader infers. The flag is not a verdict on the image, because the skill holds that visual review is a human judgment. The director needs a person to assess the banner.